**Decision guide: wp-admin or wp-woocommerce in the Wordpress MCP plugin**

The Wordpress MCP plugin in the Claude marketplace includes three components, named wp-admin, wp-content and wp-woocommerce. This guide separates two of them, wp-admin and wp-woocommerce, using the request wordings that the plugin's listing attaches to each. Both work through the WordPress MCP Adapter, which is the plugin's means of managing a WordPress site.

**Is the request about running the site itself?** That is the territory of wp-admin, described as WordPress site administration through the MCP Adapter. The listing says to use it when the user asks to "check site status", "manage users", "update settings", "check plugins", "review site health" or "manage comments".

**Does the request concern the shop?** Then wp-woocommerce applies. It provides WooCommerce store management, and the listing says to use it when the user asks about "orders", "products", "customers", "sales", "inventory", "coupons", "WooCommerce", "store" or "ecommerce".

**Are people the subject?** The wording decides the component. Managing users is listed under wp-admin, while questions about customers are listed under wp-woocommerce.

**Does neither list fit?** The third component, wp-content, is the one that manages WordPress content.

The two lists are also phrased differently. The wp-admin entries are actions that a user asks to have done, each with a verb such as "check", "manage", "update" or "review". The wp-woocommerce entries are topics that a user asks about, such as inventory or coupons.